**The `main.cpp` include template for the Zoom Windows SDK**

The `main.cpp` template in the Zoom plugin's build-errors guide (Anthropic's knowledge-work-plugins repository) fixes an order for includes. `<windows.h>` comes first, followed by `<cstdint>` and the other standard headers. The Zoom SDK headers come next, with the audio interface ahead of the participants interface. Third-party libraries follow, and the app's own headers close the list.

```cpp
// main.cpp
#include <windows.h>
#include <cstdint>
#include <iostream>
#include <fstream>
#include <string>
#include <thread>
#include <chrono>

// Zoom SDK headers - ORDER MATTERS!
#include <zoom_sdk.h>
#include <auth_service_interface.h>
#include <meeting_service_interface.h>
#include <meeting_service_components/meeting_recording_interface.h>
#include <meeting_service_components/meeting_audio_interface.h>  // BEFORE participants!
#include <meeting_service_components/meeting_participants_ctrl_interface.h>
#include <rawdata/zoom_rawdata_api.h>
#include <rawdata/rawdata_renderer_interface.h>

// Third-party libraries
#include <json/json.h>

// Your headers
#include "AuthServiceEventListener.h"
#include "MeetingServiceEventListener.h"
#include "ZoomSDKRendererDelegate.h"
```